A junior associate must show how an acquisition target is priced against similar companies. Her director sometimes hands her a list of companies to compare, and sometimes leaves the choice open.

The S&P Global plugin's tear-sheet skill, in Anthropic's financial-services repository, handles both cases in its Corp Dev (corporate development) tear sheet. If the user provided specific comparable companies, Claude queries those:

```
[Comp company] enterprise value EV/Revenue EV/EBITDA revenue growth EBITDA margin
```

Otherwise, the skill tells Claude to use the competitors tool to identify 3-5 public peers. For each peer it pulls EV/Revenue (NTM), EV/EBITDA (NTM), revenue growth % and EBITDA margin %. EV is enterprise value, and NTM means next twelve months. The results feed the Valuation Context section, with peer data written to `/tmp/tear-sheet/peer-comps.csv`. To get her director's list used, the associate supplies it in her request.